**Unsetting `efs_edc_20261119`. Empty object, `false`, or something else?**

*Using the Anthropic Python SDK, and I'd like to verify afterward that it's gone.*

Send `null`, which is `None` in Python. The zero data retention (ZDR) eligibility mark is removed by updating the user profile with the same beta that was used to create it, `platform-efs-attestation-2026-11-05`:

```python
client = anthropic.Anthropic()

profile = client.beta.user_profiles.update(
    "uprof_011CZkZCu8hGbp5mYRQgUmz9",
    policy_attestations={"efs_edc_20261119": None},
    betas=["platform-efs-attestation-2026-11-05"],
)

print(profile.policy_attestations)
```

Replace the profile ID with your own. For verification, look at the printed `policy_attestations`: the `efs_edc_20261119` key no longer appears. Make this call only after you've stopped sending the end customer's requests with ZDR, since the update doesn't do that, and only if they don't also have Enterprise Frontier Safeguards through you.